Priya is adding video calls to a tutoring app and has found three blog posts that spell the same Zoom endpoint differently. She wants one list she can trust.

The partner-built Zoom plugin in the anthropics/knowledge-work-plugins repository has such a list. The file `video-sdk-api.md`, in the `references` folder of its `rest-api` skill, calls itself the authoritative endpoint inventory for the Zoom Video SDK API. Its basis for that claim is that it mirrors the official Zoom API Hub OpenAPI document, and its methods and paths are generated from that document's `paths` object.

The OpenAPI JSON that the file mirrors is here:

```
https://developers.zoom.us/api-hub/video-sdk/methods/endpoints.json
```

Priya can take method and path names from `video-sdk-api.md` and, whenever she wants to double-check one, compare it with that JSON.